Waiting happens at two points in an async tool loop on the Claude Messages API, a loop that runs slow tools in the background. One is the hold, where the loop leaves a `wait` call unanswered until a running call finishes or a time limit passes. The other follows a turn that Claude ended while a call was still running. At both points, the loop should stop waiting when the user sends a message.